A credit surveillance associate spends his mornings on individual loans rather than whole transactions. Before asking his manager for a new data connection in Claude, he checks whether anything on offer works at the level of a single loan and whether news items are part of it.

The Morningstar Credit Analytics connector for Claude has tools named for both. Its Claude marketplace listing shows three loan tools: LoanSearch, LoanDetails and LoanModeUi. It also shows two newsflash tools: get_newsflash_for_loan and newsflash_search. The spelling differs between the groups, which matters when he writes up his request: the loan tools use joined, capitalized words, while the newsflash tools are lowercase with underscores. These five sit beside the connector's deal, explorer and portfolio tools, and the connector is added with the "Add to Claude" button on its listing at claude.com.